**Wildcard event names in Claude Code mods**

`'classic.*'` and `'*'` are wildcard event names that a Claude Code mod can pass to `on` when it registers a hook, its event handler. `'classic.*'` matches every settings hook event. `'*'` matches most events, with one stated exception: it does not match the telemetry events. Those take their own event name together with a `{ to: 'collector' }` filter. With `hook` as the handler function, the JavaScript is:

```javascript
on('classic.*', hook)
on('*', hook)
```